Moving a Claude Sonnet 5.6 integration onto Amazon Bedrock (bedrock-runtime) means changing the model identifier, because Bedrock names the model `global.anthropic.claude-sonnet-5-6`. The other AWS option, Claude Platform on AWS, does not use that longer form. It shares the short ID with the Claude API, Microsoft Foundry, and both the Google managed and Anthropic managed versions of Claude Models on Google Cloud. On all of those, the string is `claude-sonnet-5-6`.